`allowManagedMcpServersOnly` turns on the MCP allowlist lock in Claude Code when any admin source sets it to `true`. Admin sources are remote settings, MDM or OS-level policies, and managed settings files, ranked in that order. While the lock is on, the managed `allowedMcpServers` list comes from the highest-ranked admin source that sets one. The lock blocks servers only when a managed source, or parent settings passed in by a host application, supplies an `allowedMcpServers` list. This requires Claude Code v2.1.273 or later.

```json
{
  "allowManagedMcpServersOnly": true
}
```